An API overload that lasts several minutes can end a long background tool run on the Claude Messages API. Anthropic's Python async tool loop tutorial stops all running work once its loop ends, which happens when the last retry fails or the SDK doesn't retry an error. To survive longer, an application catches connection and overload errors itself and sends the request again while calls run, adding a delay and a limit. The built-in cushion is usually under a minute, more if the API specifies a wait, and comes from `max_retries`:

```python
client = anthropic.Anthropic(max_retries=10)
```